**Q: For a research project I need every word Claude reasoned through, not a condensed version. What do I change in my Claude API request?**

Nothing in the request will get you there. The thinking feature has a `display` setting, but the raw thinking is unavailable under all of its values. Any text that you see in a thinking block is a summary, written by a different model from Claude's full thinking, with the key ideas kept. Needing the raw version is rare, and the route for it goes through people instead of parameters: contact Anthropic sales at sales@anthropic.com.